To see whether Anthropic has a restriction or ban open on an end customer's Claude API user profile, read `enforcement_status` (one value is `"unrestricted"`) and `enforcement_actions`. The customer's standing in the Anthropic programs that the API reports appears elsewhere, under `programs`, where the Cyber Verification Program has the key `cyber`. That program data plays no part in attributing requests. All three values come from Anthropic, so a `POST /v1/user_profiles` body should not include them.